**Does the Claude Console generate the key for me?**

*Q: Beginner here. I expected to click something in the Claude Console and have it create my customer-managed key. Is that how it goes?*

No, the key starts on your side. A customer-managed key (CMEK) lives in your organization's key management service, so the first step is to create it there and register it with Anthropic. Only after that can you attach it to a Claude Platform workspace. AWS KMS, Google Cloud KMS, and Azure Key Vault each have a separate setup guide, so follow the one for the service that will hold your key. An Organization Admin then attaches the registered key in the Claude Console. Choose carefully, since an attached key can't be detached or swapped for another.